AI fluency is, in Anthropic's words, "the foundation required to have impact." The company reports three things that it sees when its employees become AI fluent. They form teams flexibly around real problems, they take on projects with expanded scope, and they learn from company experts at scale. Anthropic made these observations in its August 20, 2026 post about Claude Academy.